Tables, joins, filters, group by, order by and limit are the elements of a SQL query builder playground. Routes, methods and a request/response field builder make up an API endpoint designer, and the sequence source → filter → map → aggregate → output describes a data transformation pipeline. All three are among the example topics suggested by the data-explorer template, which Claude Code's Playground plugin uses for single-file HTML explorers about data and query building.